# Identifier Reference: Zoom Probe SDK Calls and Skill Triggers

The `probe-sdk` skill in the partner-built Zoom plugin for Claude, part of Anthropic's knowledge-work-plugins repository, uses two sets of exact strings: names from the Zoom Probe SDK, which runs preflight diagnostics before users join, and the phrases that trigger the skill.

## Calls that run diagnostics

- `diagnoseAudio` runs the targeted audio diagnostic.
- `diagnoseVideo` runs the targeted video diagnostic.
- `startToDiagnose` starts the comprehensive network diagnostic, and its stats are streamed to the UI.

In the skill's common lifecycle pattern, the two targeted calls make up the third step and the network diagnostic is the fourth.

## Calls that stop and clean up

The sixth and final step of that lifecycle groups four names:

- `stopToDiagnose`
- `stopToDiagnoseVideo`
- `releaseMediaStream`
- `cleanup`

## Phrases that trigger the skill

Nine triggers are declared in the skill's frontmatter. Those that name the product are "probe sdk", "zoom probe" and "@zoom/probesdk". Those that describe a task are "media diagnostics", "network diagnostic", "preflight check", "diagnose audio video", "browser compatibility diagnostics" and "diagnostic report". Several of the task phrases correspond to lifecycle steps: "diagnose audio video" matches the `diagnoseAudio` and `diagnoseVideo` step, "network diagnostic" matches the `startToDiagnose` step, and "diagnostic report" matches the fifth step, in which the final report is produced.